**`ANTHROPIC_API_KEY` in the Rust MCP client**

`ANTHROPIC_API_KEY` holds the Anthropic API key, obtained from the Claude Console, that `mcp-client-rust` uses for the Messages API. This Rust tutorial client for the Model Context Protocol (MCP) reads the key only when it sends a request, not in its constructor. As a result, it can connect to an MCP server and list that server's tools with no key configured. Keep the key secure, and add `.env` to `.gitignore` when the key is stored there.

```bash
echo "ANTHROPIC_API_KEY=your-api-key-goes-here" > .env
echo ".env" >> .gitignore
```